"It's one short line, so it can't be the cost problem." That is the view of an engineer whose esports commentary helper opens its system prompt with the live match score, refreshed on each Claude API request.

With Claude's prompt cache, position matters and length does not rescue a badly placed line. The cache reuses a request prefix only while it matches byte for byte, so a change at the top of the system prompt breaks the match for all that follows. Anthropic tested this with a status line of just 25 tokens. At the front of the system prompt, it caused each request to write the whole conversation to the cache. Moved to the end of the newest user turn, the same line left the cache read intact.

The score belongs at the end of the newest user turn, past the last cache breakpoint, with earlier turns left unedited.